Service accounts, federation issuers and federation rules on Claude Platform can all be managed via API. An administrator who has to maintain a federation rule, an issuer or a service account for an organization will find all three handled in one place. That place is the WIF Admin API, one of Claude Platform's organization management APIs.